A utilization review nurse at a health insurer was halfway through a provider's request for approval of a procedure when her shift ended. The next morning she wants to pick the case up without re-entering everything.

The prior-auth-review-skill in Anthropic's anthropics/healthcare repository handles this at startup. It tells Claude to check whether `waypoints/assessment.json`, the saved output of the intake stage, already exists. If the file is there and its status is not "assessment_complete", Claude offers to resume:

```
Found incomplete PA request: [Request ID]
Resume this request? (Y/N): ___
```

Answering Y loads the assessment and continues to Subskill 2, Decision & Notification. Answering N archives the old request and starts a new one. When no such file exists, the review begins at Subskill 1, Intake & Assessment.